**Product structured data in the catalog refresh**

Anthropic's small-business plugin, published in the anthropics/knowledge-work-plugins repository on GitHub, includes a skill called seo-ai-visibility. One of its reference files, `catalog_refresh.md`, describes a bulk pass over an online store: Claude scores every product, rewrites the weakest listings, and applies the changes in batches that the owner approves. Near the end of that pass comes structured data, meaning markup that states a product's details in a defined schema.

The timing of this step is fixed. Claude is told to add `Product` schema with `Offer` once the product descriptions are clean. The rewriting comes first and the markup follows it.

Before writing any markup, Claude is supposed to look at what the store already has. The reference notes that most store platforms generate this schema themselves. If Claude added its own block without checking, a product could end up with two blocks that conflict, so the instruction is to inspect the existing markup before adding a second one.

The content of the markup is also limited. The rule reads: "Only mark up what is true and visible". The items it names are price, availability, brand, SKU, and ratings. Ratings carry an added condition, which is that they must come from real reviews on the page. A product page that shows no reviews therefore gives Claude no rating to mark up.

This limit matches a rule from the rewriting stage of the same reference, which tells Claude never to invent product facts such as dimensions, materials, compatibility, certifications or country of origin.